**Advisor nudge precondition: no restraint language**

The advisor nudge, a user message that reminds an executor model to consult its advisor model through Claude's advisor tool (beta), has a precondition that lives in the system prompt. Read that prompt before writing any nudge logic. If it already asks the executor to use the advisor sparingly, with wording such as "reserve the advisor for genuine uncertainty", do not send the nudge at all. The system prompt would be asking for fewer calls and the reminder for a call now, and those two instructions conflict.